The workspace for ZDR traffic and the workspace without EFS are the two destinations for customers outside Enterprise Frontier Safeguards (EFS) on a platform that offers it through Claude Platform. The first receives Claude API requests for any customer who gets zero data retention (ZDR) instead of EFS. The second receives requests for any customer who has neither EFS nor ZDR. Neither group's requests belong in the workspace with EFS on.